**Which sample to open first for a Zoom Team Chat chatbot**

A developer about to write a first chatbot for Zoom Team Chat has several official sample apps to choose from. The Zoom plugin for Claude, a partner-built plugin in Anthropic's knowledge-work-plugins repository on GitHub, settles the choice in its reference skill, build-zoom-team-chat-app. The skill's recommended starting point is Zoom's official tutorial, the Chatbot Quickstart, found at https://github.com/zoom/chatbot-nodejs-quickstart.